Five default branches are offered to a lawyer at the end of an offer-letter review: draft the X, escalate, get more facts, watch and wait, or something else. Claude is not bound to that list. It is told to treat the five as a starting point rather than a lock-in and to fit the options to the results of the particular review. Together the branches form the next-steps decision tree that ends the `/hiring-review` skill in Anthropic's employment-legal plugin, published in the claude-for-legal GitHub repository.